A travel booking company has one agent that plans itineraries and hands fare lookups to a second agent. On its self-hosted Claude Managed Agents server, the planner is the coordinator and the fare agent works as its subagent. An engineer pauses the fare agent after odd results and expects the planner's working files to be held safe during the investigation.

That expectation is wrong: the pause doesn't protect the `/workspace` files of a coordinator that wasn't paused itself. The coordinator's session isn't paused when only the subagent is.

The engineer can find the affected coordinators by looking for sessions that have the fare agent in `agent.multiagent`, and can then pause each of those coordinators. The list of the fare agent's own sessions leaves out these coordinator sessions. Files worth keeping can be copied from the running container or pod, or from a read-only mount of the volume.